**Q: New to this. How does the commerce-agents reference treat text my agent didn't write, and things it remembers?**

Each passes through a control in the `anthropics/commerce-agents` reference. Third-party text is sanitized, fenced and capped rather than read as-is. The code is `Fence` in `commerce_common/fencing.py` plus the `fencing.py` of each role (shopping or merchant), and rules 1–4 of the commerce-builder plugin's commerce-trust-safety skill cover it.

Remembered facts are schema-validated and go through one write filter, implemented in `commerce_common/memory.py` and covered by commerce-trust-safety rules 12–15. The `/review-commerce-agent` command lists both patterns in its conversion table, against agents that read third-party text as-is or remember facts without a filter.